A desktop support lead at a hotel chain is combining folder-based and label-based rules for the Claude Office add-in, and some users may be on older add-in versions. Versions released before the `file_path` identifier drop any `access_policies` statement that contains it. She therefore keeps `file_path` identifiers in their own statements, so older versions still apply the label rules, though the path rule won't apply there.

Her test plan covers the other limits. `file_path` gates only the open document; uploads have no path, so it never matches `uploaded_file`. A document with no path, either unsaved or one Office can't report a path for, never matches a `deny` and is refused under an `allow` list. When a user saves a document to a new location, the add-in judges it by the new path once the pane regains focus.